# Questions and answers: Claude Code refusals where nothing was sent

**Where do these refusals show up?**
Refused cross-session messages (messages Claude sends to another of your Claude Code sessions on the same machine) and refused agent team shutdown approvals appear in the sending session's tool result.

**Claude tried to pass a huge log to my other session and saw `Message too large for cross-session delivery`. Will a retry work?**
No. The serialized message was over the limit of 1,048,576 characters, the other session received nothing, and the same text fails again. Ask Claude to save the log to a file and send the path, to summarize it, or to split it across several shorter messages.

**What should I do about `Too many messages to this session just now`?**
Usually nothing. A rapid burst reached what the recipient's inbox accepts, so Claude Code refused the next send. Claude then batches what remains into one message or waits. If your own prompt caused the burst, ask Claude to combine the rest into a single message.

**Did Claude Code always report these two failures?**
No. An oversized message was reported as sent before v2.1.235, and sends over the recipient's rate limit were reported as sent before v2.1.236. In both cases the receiving session dropped them unread.

**Why was a shutdown approval refused with `Only a teammate can approve a shutdown request`?**
The session that sent it wasn't running as a teammate, so nothing was sent and nothing shut down. A teammate receives a `shutdown_request` message and approves it itself.

**I got that refusal in a former teammate that I reopened with `claude --resume`. How do I close it?**
Run `/exit` at that session's prompt.